Mixed raw audio from a Zoom meeting is requested by passing `true` as the last argument of the audio subscription call. The Meeting SDK Bot (Linux) guide in the partner-built Zoom plugin does this in Step 4, chaining from the meeting service to the audio controller and then to the audio helper:

```cpp
meetingService->GetMeetingAudioController()->GetMeetingAudioHelper()->subscribe(audioDelegate, true)
```

On success the sample logs "[AUDIO] Subscribed to mixed audio". The object passed as `audioDelegate` has the type `IZoomSDKAudioRawDataDelegate`.